**`entryId` and `apiKey` on a `ZoomCCItem`**

`entryId` and `apiKey` are the two values that can populate a `ZoomCCItem`, the item an iOS app builds to initialize a service in the Zoom Contact Center SDK. Which one the app fills in depends on the channel type it selected, out of `.chat`, `.video`, `.ZVA` and `.scheduledCallback`. The iOS SDK lifecycle reference in the partner-built Zoom plugin, in Anthropic's `knowledge-work-plugins` repository, makes this the third step of service initialization.

```
entryId
apiKey
```